The `lifecycle` setting `create_before_destroy` solves a rename problem with `anthropic_service_account` in the Anthropic Terraform provider. A new name replaces the account, and the Claude API declines to archive the old account as long as a federation rule targets it. Add the setting like this:

```hcl
resource "anthropic_service_account" "ci" {
  name        = "research-ci"
  description = "Deploys the research team's agents from CI."

  lifecycle {
    create_before_destroy = true
  }
}
```